A blended margin can fall even when no product's margin changes. With Product A at 60% and Product B at 40%, moving from a 50/50 mix to 40% A and 60% B takes the blend from 50% to 48%. Over segments i, Mix Effect = Sum of (Budget Rate_i x (Actual Volume_i - Expected Volume_i at Budget Mix)), while Rate Effect = Sum of (Actual Volume_i x (Actual Rate_i - Budget Rate_i)). The variance-analysis skill in Anthropic's finance plugin calls this rate/mix decomposition and uses it for blended rates across segments with different unit economics.